A measured diff in a Claude API cost-optimization pass (`/claude-api cost-optimize`) is a single-lever change that was applied and then tested in runs the user approved. It reports two things: expected cost per task set against measured cost per task, and whether the pass rate held or not. Each lever, such as caching or effort, sits in a diff of its own so that those results can be attributed to it.